**Handing back an inventory lookup to the agent**

An application gives its Claude Managed Agents (beta) agent a custom tool that checks stock levels, and the lookup has just returned an answer. To deliver it, the application puts the answer in a `text` block within a `content` array, sets the boolean `is_error` to `false`, and identifies the tool use through `custom_tool_use_id`:

```json
{"type": "user.custom_tool_result", "custom_tool_use_id": "sevt_abc123", "content": [{"type": "text", "text": "42 units in stock"}], "is_error": false}
```

The event type for this reply is `user.custom_tool_result`.